**Q: I'm new to Claude Platform. Can Claude actually read a link I give it, or do I have to scrape the page myself and paste it in?**

Claude can read it. The web fetch tool on Claude Platform lets Claude retrieve the full content of specified webpages and PDF documents, which adds live web content to its context. You don't need your own scraper for those pages. Once the tool is enabled, Claude determines when a fetch is needed based on the prompt and the URLs available to it. The Claude API retrieves the content, and Claude analyzes it and writes a response, with citations if you want them, since citations are optional.